**Q: We're an in-house team. Am I right that the nda-review skill in Anthropic's claude-for-legal commercial-legal plugin won't ask us to pick a matter every time we triage an NDA?**

Yes, provided you keep the default. The skill tells Claude to check `## Matter workspaces` in the practice-level CLAUDE.md configuration file. If `Enabled` is `✗`, which is the default for in-house users, Claude uses practice-level context and the matter machinery stays invisible.

The question comes up when workspaces are enabled and no matter is active. In that case the skill has Claude ask: "Which matter is this for? Run `/commercial-legal:matter-workspace switch <slug>` or say `practice-level`."